A win-back email for inactive subscribers can be prepared in Claude with the sender's own brand colours and fonts applied and with its subject line and preview text filled in. What comes out is a saved draft, and reviewing and sending it remain steps the user takes in the marketing platform itself. The Claude marketplace plugin that does this drafting is Campaign Monitor.